**What goes in the settings so Claude Code signs in to our gateway with Okta or Entra ID?**

*The client is registered. Now I need the JSON.*

Put the LLM gateway address and an `inferenceIdpOidc` object, which describes your identity provider, in `managed-settings.json`. This requires Claude Code v2.1.347 or later. An Okta version looks like this:

```json
{
  "env": {
    "ANTHROPIC_BASE_URL": "https://llm-gateway.example.com"
  },
  "inferenceIdpOidc": {
    "clientId": "YOUR_CLIENT_ID",
    "issuer": "https://YOUR_ORG.okta.com",
    "redirectPort": 53180
  }
}
```

Here `clientId` is the ID you copied at registration, and `53180` is the example port from the redirect address. Microsoft Entra ID differs in two ways: leave out `redirectPort`, and use `https://login.microsoftonline.com/YOUR_TENANT_ID/v2.0` as the `issuer`.